Upgrading a conversation to a more capable Claude model can still leave the earlier reasoning unread, so confirm the specific pair first. Claude Opus 5.6 reads thinking blocks from Claude Opus 5.5, for example, but not from Claude Fable 5.1. A separate risk is the request's thinking type, because one that the target model doesn't accept is answered with a 400 error. Both checks belong to planning a model switch on models with preserved thinking.